**`gen_ai.usage.input_tokens` and the prompt cache**

`gen_ai.usage.input_tokens` is the input token count on Claude OpenTelemetry spans from the Claude API and the Anthropic SDK. The value already includes tokens read from the prompt cache and tokens written to it. When summing a request's tokens, use this attribute as it stands and don't add the cache attributes on top, since that would count the cached tokens a second time.